**Forwarding developer identity to a proxy in front of Amazon Bedrock**

A proxy you run between the Claude apps gateway and Amazon Bedrock can learn which developer sent each request, provided `gateway.yaml` declares it as `provider: anthropic` rather than `provider: bedrock`. Requests then arrive in the Anthropic Messages format, and converting them for Bedrock is the proxy's job. Putting the identity option, `forward_user_identity`, on a Bedrock upstream doesn't work: the gateway stops during startup and reports `Unrecognized key(s) in object: 'forward_user_identity'`.